**CMEK key location and protection level in Google Cloud KMS**

A Google Cloud KMS key for Anthropic's customer-managed encryption keys (CMEK) feature can be in any Cloud KMS location. Two locations, `us-east5` and `us-central1`, give the lowest latency. For the key's protection level, Anthropic strongly recommends HSM. Software protection is also possible: with the gcloud CLI, it results from omitting `--protection-level=hsm` when creating the key.